**`scan_did_not_finish` or `scan_unavailable`: the next action for each**

`scan_did_not_finish` and `scan_unavailable` are `reason` values on an `errored` content scan in the Plugins API, and each has its own next step. For `scan_did_not_finish`, get a new scan of the plugin version's files. For `scan_unavailable`, check the unavailable result before doing anything else, beginning with another read of the version after a few minutes. One limit applies to rescans: when a new scan of the same files ends `errored` with the same `reason`, do not upload those files again, and contact support.